Back from a week of bird surveys, Kwame plugs an SD card into his Windows laptop and attaches its data folder in Claude Desktop on third-party (3P). The agent reads and edits his field notes on the card, but the script that should merge the count tables cannot get to them.

Removable drives are only partly reachable on Windows. A user can attach a folder on a USB stick or an SD card, and file tools work there. The sandbox, the VM in which the agent runs code, does not mount removable drives, so shell commands cannot reach them. Kwame should copy the relevant files to a local folder, attach that folder, and have the agent run the script or build against the copy.